**Q: Claude made a spreadsheet during someone's chat. Is there an API call that gets me the actual file rather than just the text of the conversation?**

Yes. The Compliance API, part of the Claude API, has an endpoint named "Download a Claude-generated file" for this case. It returns the binary content of a file that the assistant created via tool use in a Claude chat, so the response is the file's bytes.

The call is `GET /v1/compliance/apps/chats/generated-files/{claude_gen_file_id}/content`. You identify the file by its generated-file id, which appears in the chat's messages under `chat_messages[].generated_files[].id` when you call `GET /v1/compliance/apps/chats/{claude_chat_id}/messages`.